During the morning rush, a bakery chain's ordering assistant sometimes gets failures back from Claude. The Java code searches each error's text for words like "limit" to decide whether to wait and retry, and the developer distrusts that string matching.

The Claude API Java SDK offers typed exceptions, meaning separate exception classes that a `catch` clause can name. They are in the package `com.anthropic.errors`, which includes `AnthropicServiceException`, `RateLimitException` and `NotFoundException`, among others.

```java
import com.anthropic.errors.NotFoundException;
import com.anthropic.errors.RateLimitException;

try {
    // call Claude here
} catch (RateLimitException e) {
    // wait, then retry the order
} catch (NotFoundException e) {
    // log it for the developer
}
```

With these clauses, the exception's class selects the handling and the text search can be deleted. The imports come from `com.anthropic.errors`, separate from the `com.anthropic.models` packages that hold requests and responses.